Passing the parent organization's own ID to `GET /v1/compliance/organizations/{organization_id}/security_posture` does not return results. Neither does a non-UUID, an unknown or deleted organization, one under another parent, or one that a single-organization key does not cover. A valid ID can fail too: the organization may be off Claude Enterprise, lack Security posture (Claude Console organizations do), have the Security posture page turned off, or not be served by the endpoint. A failed availability check has the same effect, though a later call can succeed. The Compliance API answers all of these with 404 `not_found_error`.